**Per-turn reminders that keep the prompt cache**

An agent loop on the Claude API can remind Claude of something on every turn and still hit the cache, provided the history only grows. Add a block like the one below to the user message, positioned after its `tool_result` blocks, and leave it there in all later requests along with older reminders.

```json
{"type": "text", "text": "<this turn's reminder>"}
```

Each previous prompt then remains an unchanged prefix of the next. Removing the reminder one request later would rewrite that prefix and invalidate the messages cache; this is the inject-then-delete pattern that the kept text block replaces.